Typing `rm -r data` from the wrong folder is the mistake that a dairy cooperative's developer fears while wiping the keys of a breached Claude connection on a shared host.

For a compromised MCP tunnel in Claude Enterprise installed with Docker Compose, the stored credentials are removed by deleting `data/`. The command gives the full path, which protects other directories with that name:

```bash
sudo rm -r /path/to/mcp-tunnel/data
```

If the security team needs evidence, one copy goes into encrypted offline storage before this runs.

The developer wants to reuse the same directory for the new tunnel, which is allowed unless the old banner said "This is a beta tunnel." The "Prepare the deployment directory" commands of the setup are then replaced by this one, run in that directory:

```bash
sudo install -d -m 0700 -o 65532 -g 65532 data
```